`legal-builder-hub` is the ecosystem plugin in Anthropic's Claude for Legal repository. It handles discovering and installing community-built legal skills, and it wraps that process in a trust layer. The layer consists of watched registries, SHA-pinned updates, a QA framework, and a mandatory trust check before anything lands in the user's environment. The QA framework is run as a slash command:

```
/legal-builder-hub:skills-qa
```